The `tres-export-3rd-party-contacts` skill (TRES Finance plugin for Claude Code) infers each address's network from its format, because the TRES `accountTxsSummary` API returns no network field. The skill calls this a best-effort heuristic. An address that matches none of its patterns is labelled "Unknown". One that starts with `0x` and is 42 hex characters long is labelled "EVM", a deliberately broad label: the address alone cannot show whether it is on Ethereum, Polygon, Arbitrum, Base, Avalanche, BSC or another EVM-compatible chain.